A fitness-coaching app shows a status badge beside each workout plan that Claude Managed Agents is preparing. The developer intended to copy the session's details straight from Anthropic's incoming notification into the database, then found that the body holds almost nothing to copy.

That is how Managed Agents webhooks are designed. These POST requests, which Anthropic sends when a resource changes state, have thin payloads: the event type and resource IDs, and no more. A delivery says which resource changed, and the handler has to fetch that resource to learn its current state. In Python, with `event` being the verified result of `client.beta.webhooks.unwrap()`:

```python
data = event.data
if data.type == "session.status_idled":
    session = client.beta.sessions.retrieve(data.session_id)
```

The badge is updated from `session`. The ID to use is the one named for the resource, `data.session_id`, because the generic `data.id` is deprecated.